**Q: What order do the clauses go in for a Salesforce SOQL query? I can never remember where `USING SCOPE` and `OFFSET` belong.**

`USING SCOPE` follows `FROM`, and `OFFSET` follows `LIMIT`. The API reference in the salesforce plugin of Anthropic's claude-tag-plugins repository lays out the full order, with optional clauses in square brackets:

```
SELECT fieldList [, (childSubquery)]
FROM objectType
[USING SCOPE filterScope]
[WHERE conditions]
[WITH SECURITY_ENFORCED]
[GROUP BY fieldGroupBy [HAVING condition]]
[ORDER BY fieldOrderBy [ASC|DESC] [NULLS {FIRST|LAST}]]
[LIMIT n]
[OFFSET n]
[FOR {VIEW | REFERENCE | UPDATE}]
```

`HAVING` is an optional part of `GROUP BY`, and `ORDER BY` accepts a direction plus `NULLS FIRST` or `NULLS LAST`. `OFFSET` carries a warning: its maximum is 2000, and it should be avoided for deep paging.